Lena contributes to an open-source charting library entirely from GitHub Codespaces. She noticed that she can shut her codespace down on Friday, start it on Monday, and still be signed in to Claude Code. Then she rebuilt the container to pick up a new dependency, and her login and history were gone.

Both observations match how Codespaces treats `~/.claude`, the directory where Claude Code stores its authentication token, user settings, and session history. It persists across stop and start but is cleared when the container is rebuilt. The standard dev container persistence setup therefore applies in Codespaces too: a named volume at `~/.claude`, with `CLAUDE_CONFIG_DIR` pointing to the same path in `devcontainer.json`.

```json
"mounts": [
  "source=claude-code-config,target=/home/node/.claude,type=volume"
],
"containerEnv": {
  "CLAUDE_CONFIG_DIR": "/home/node/.claude"
}
```

This example assumes `remoteUser` is `node`; otherwise `/home/node` changes to that user's home directory.